**Q: How did people on Anthropic's Inference team cope with languages or ML concepts they didn't know?**

They leaned on Claude for both, according to Anthropic's July 24, 2025 article "How Anthropic teams use Claude Code". When the Inference team needed to test functionality in an unfamiliar language like Rust, they explained what they wanted to test, and Claude wrote the logic in the codebase's native language. Team members without machine learning (ML) backgrounds depended on Claude to explain model-specific functions. Research that normally required an hour of Google searching took 10-20 minutes, a change that Anthropic described as an 80% reduction in research time.